The volunteer who looks after a local history society's website dreads one kind of report: a long, flat list of failed addresses with no hint of which page holds each one or how to fix it. He wants to know what he would actually get back from a check before he spends a Saturday on it.

The Claude marketplace listing for the Broken Link Checker plugin describes a different kind of result. According to the listing, Claude groups the dead links by cause, so links that fail for the same reason appear together. For each dead link, the listing says, Claude tells three things: where it is, what is wrong and what to do. The outcome is described as a short list of repairs. For the volunteer, that means each entry names a location, a problem and an action he can take.